**Skipping the discovery step**

Consider an identity provider whose OIDC discovery endpoint answers only inside your network, although its key set can be fetched from the public internet. Claude Platform's Workload Identity Federation handles this case, and also providers with no discovery document at all, by fetching the JWKS straight from an address you name. The registered `issuer_url` is then matched as text against `iss` and is never contacted. Set the issuer's `jwks` field to the `explicit_url` type:

```json
{ "type": "explicit_url", "url": "https://..." }
```